**Headers of the beta List Models endpoint**

`anthropic-version`, `anthropic-beta` and `anthropic-workspace-id` are the three optional headers accepted by `GET /v1/models`, the Claude API's beta endpoint for listing models. `anthropic-version` and `anthropic-workspace-id` each take a string, and `anthropic-beta` takes an array of `AnthropicBeta` values. The request below sends one of them, `anthropic-version`, together with the API key.

```bash
curl https://api.anthropic.com/v1/models \
    -H 'anthropic-version: 2026-10-21' \
    -H "Authorization: Bearer $ANTHROPIC_API_KEY"
```